User-defined tools in the Claude Messages API give Claude access to functions that a developer wrote. The developer passes the tool in the request's `tools` list with an `input_schema`, which describes the arguments the function takes. Claude does not execute the function itself. It returns a `tool_use` block, and the developer's application runs the call. In the Anthropic Python SDK, such a definition looks like this:

```python
tools = [
    {
        "name": "get_weather",
        "description": "Get the current weather for a given location.",
        "input_schema": {
            "type": "object",
            "properties": {
                "location": {
                    "type": "string",
                    "description": "City and state, e.g. San Francisco, CA",
                }
            },
            "required": ["location"],
        },
    }
]
```